**We're automating onboarding for Claude Enterprise and want new hires placed in RBAC groups by a script. How do I add someone, and will it work for every group?**

Use the member endpoint in the Claude API's beta organization API, which adds a User to an RBAC Group:

```
POST /v1/organizations/rbac_groups/{rbac_group_id}/members
```

It will not work for every group. Groups provisioned by an identity provider have source type `"scim"`, and the membership of those groups cannot be modified via the API. An onboarding script therefore can't add people to a `"scim"` group with this call. Groups created via the API are labeled differently, with source type `"direct"`.